**Keeping one resolution per raw Zoom video file on Windows**

Raw video saved from the Zoom Meeting SDK on Windows should go into a new file each time the resolution changes, and the console output is the place to check for such changes. The size given to ffmpeg must equal the actual resolution; for 1280x720 video the command is:

```cmd
ffmpeg -video_size 1280x720 -pixel_format yuv420p -f rawvideo -i output.yuv output.mp4
```

Mixed resolutions or incorrect parameters lead to the problem that the Zoom plugin's Windows reference (Anthropic's knowledge-work-plugins repository) titles "YUV video file is corrupted when played".